To cancel a webhook subscription to MCP events, a client repeats the event name, arguments and callback URL that it subscribed with, as in these params:

```json
{
  "name": "incident.created",
  "arguments": { "severity": "P1" },
  "delivery": { "url": "https://proxy.example.com/hooks/client123" }
}
```

Sending the derived subscription `id` instead is not accepted. The server adds the `principal` from the authorization layer, which completes the key `(principal, delivery.url, name, arguments)` shared with `events/subscribe`, and answers with an empty `Result`. In the MCP Events extension (SEP-3415, created 2026-10-05, status Final), the method that takes these params is `events/unsubscribe`.